Henrik maintains his family's Debian machines and has just fetched a key file for the Claude desktop app. The download printed nothing, and he wants proof that the file is the right one before he tells apt to trust it.

The setup for Anthropic's apt repository, which delivers the Claude desktop app on Linux (beta), includes that check. Before registering the repository, he inspects the key:

```bash
gpg --show-keys /usr/share/keyrings/claude-desktop-archive-keyring.asc
```

The output contains a fingerprint, the string that identifies the key. The only fingerprint gpg prints should be `31DDDE24DDFAB679F42D7BD2BAA929FF1A7ECACE`, which confirms that the key downloaded and belongs to Anthropic.

Doing this now spares Henrik a later failure, since a missing or wrong key makes `apt update` stop with `NO_PUBKEY BAA929FF1A7ECACE`. If gpg prints an error instead of the fingerprint, he fixes the cause and reruns the command.